After a fellow administrator edited the desktop setup, Mei Lin noticed that a centrally supplied tool connection seemed to reach a different tenant. The model provider was untouched, so she assumed that no identity change would be on record.

The Compliance API does record it. In the `claude_desktop_deployment_configuration_updated` activity, which tracks the organization's Claude Desktop deployment configuration, the optional `identity_settings_changed` array reaches beyond inference settings. For a managed MCP server (one set up in that configuration), it covers which preset the server is, plus its search provider, tenant, client, cloud and scope. It also covers the claude.ai import client id. Mei Lin calls GET `/v1/compliance/activities` and looks for paths like these:

```
mcp.managedServers["<server name>"].tenantId
claudeAiImport.oauthClientId
```

A listed path means that the update added, changed or removed that value. The old and new tenant values are not shown.